**Decision guide: where a non-lawyer takes an invention screen memo**

This guide covers memos from `/invention-intake`, the skill in the ip-legal plugin of Anthropic's claude-for-legal GitHub repository that triages invention disclosures. For users in a non-lawyer role, the skill prescribes a closing notice for the memo, and that notice settles the questions below.

*Does the memo tell me whether my invention is patentable?* It does not. The notice describes the memo as a screening tool for the disclosure and says it is not a patentability opinion.

*Who decides whether to file?* In the notice's words, "The decision about whether to file — and how — belongs to a registered patent attorney or agent." Both the choice to file and the manner of filing rest with that practitioner.

*Whom do I approach if no patent counsel has been engaged?* The notice fills in one of two starting points. The first is a contact from the practice profile, which the plugin's cold-start interview writes. The second is the IP referral service of the professional regulator, which varies by place:

| Jurisdiction | Referral starting point |
|---|---|
| US | State bar |
| England & Wales | SRA/Bar Standards Board |
| Scotland | Law Society |
| Northern Ireland | Law Society |
| Ireland | Law Society |
| Canada | Law Society |
| Australia | Law Society |
| Anywhere else | The jurisdiction's equivalent |

The list is open-ended, since the notice ends it with "or your jurisdiction's equivalent." A user outside the named places looks for the comparable regulator's referral service locally.